**Questions and answers: where RAINN uses Claude**

*Who described RAINN's use of Claude, and where?*
William Bondurant, CTO of RAINN (the Rape, Abuse & Incest National Network), spoke in a Q&A that Anthropic published among its customer stories, in the Beneficial Deployments category. RAINN is listed there as a small organization based in North America. The subject is its engineering team's use of Claude Code to build crisis-support infrastructure while crisis support remains fully human.

*Does Claude talk to survivors?*
According to Bondurant, it does not. "We're not putting a bot up to triage people," he said. RAINN's stated principle is that AI exists to get survivors to human support faster, not to take the place of people.

*What did Claude Code change for the engineers?*
Bondurant said an integration with a messaging platform like Signal once meant months of engineering work. With Claude Code, his small team can build one in a fraction of the time.

*Why does that efficiency matter to a crisis-support organization?*
He said that when RAINN doesn't have to spend on building a channel by hand, the funding can go to its victim services.

*Is Claude used outside engineering?*
Yes. Bondurant said, "Claude is our connector." He explained that it enables RAINN to run a single suite integrated with its existing applications rather than a stack of separate solutions. The finance team, for example, works inside Excel with connectors Claude provides to the accounting and personnel management tools.